Clear but concise prompting reduces latency on the Claude API by removing unnecessary details and redundant information, which leaves the model fewer tokens to process. The word "clear" sets the limit on how far to cut. Claude lacks context on the developer's use case, so if shortened instructions become unclear, it might not make the inferences the developer intended. The prompt still has to convey its intent.